# How to verify a Claude Managed Agents webhook in Java

A webhook from Claude Managed Agents (beta) reaches your server as an HTTP request that carries an event. The Anthropic Java SDK verifies and parses such a request with one method, `client.beta().webhooks().unwrap(...)`.

**Step 1: supply the signing secret.** Put the secret in the `ANTHROPIC_WEBHOOK_SIGNING_KEY` environment variable and build the client with `AnthropicOkHttpClient.fromEnv()`. A client built this way picks up the secret from that variable.

**Step 2: keep the raw body.** Capture the request body exactly as it arrived. Do not parse it into an object and serialize it again, because `unwrap` expects the body as received.

**Step 3: collect the headers.** Gather the request headers into a `Map<String, List<String>>` and wrap them in the SDK's `Headers` type with `Headers.builder().putAll(...)`.

**Step 4: call `unwrap`.**

```java
import com.anthropic.client.okhttp.AnthropicOkHttpClient;
import com.anthropic.core.UnwrapWebhookParams;
import com.anthropic.core.http.Headers;

var client = AnthropicOkHttpClient.fromEnv();

var webhookEvent = client.beta().webhooks().unwrap(UnwrapWebhookParams.builder()
    .body(rawBody)
    .headers(Headers.builder().putAll(requestHeaders).build())
    .build());
```

Here `rawBody` is the untouched body from step 2, and `requestHeaders` is the map from step 3. Note the two packages: `UnwrapWebhookParams` lives in `com.anthropic.core`, while `Headers` lives in `com.anthropic.core.http`.

**Step 5: handle both outcomes.** The method checks the signature, checks the timestamp, and parses the event, which ends up in `webhookEvent`. The other outcome is a thrown `AnthropicWebhookException`. Place the code that acts on the event after the call, so that it runs only for a request that passed verification.